**Entering a Linked billing spend cap in the Claude Console**

The spend cap field in the Claude Console accepts whole dollars and sets how much a linked app can bill the customer monthly. Its floor is $0 USD, a value that refuses every request. There is no practical ceiling once the app is live; other rules apply until then. After any edit, expect roughly a minute before the new value is enforced. Linked billing is a beta feature of Claude Platform, so this behavior can change.